**Q: Image-heavy sessions worry me. I'm planning to bump the request size cap on our self-hosted Claude Managed Agents server to be safe. Good idea?**

Only if your model gateway accepts larger calls. That is the one case in which you should raise `limits.max_model_request_bytes` (`CMA_LIMITS__MAX_MODEL_REQUEST_BYTES`). The setting is the most bytes of messages that one model call can hold, and its default is `67108864`, or 64 MiB.

Going over the cap doesn't end a session right away. The server first drops images and PDFs, and then it summarizes. If the messages still don't fit after both steps, the session ends permanently. Any value other than the default should be at least 1 MiB.